**Dating four late-November 2026 error additions in the Ruby SDK**

Image dimensions got an error code, `image_dimensions_too_large`, on 2026-11-20 in version 2.12.0 of the Anthropic Ruby SDK. Ten days later, on 2026-11-30, cost report size limits received error codes, workspace updates gained `user_profile_cleared`, and the Admin API gained `api_key_requester_unconfirmed`. Those three later additions belong to version 2.15.0.